Radio producers want Claude to tag clips in their audio archive, so the station's developer plans to request `docs:write`. The archive's MCP server, reached through an MCP tunnel in Claude Enterprise, names only `docs:read` in its `401` response, and the developer intends to let Claude register itself as a client.

Under **Tunnel OAuth configuration**, the connector setting that holds OAuth URLs and scopes, dynamic client registration doesn't take its list from the form. Claude registers the scopes named in the MCP server's `401` response. When that response names none, it registers the ones in `scopes_supported` of the server's protected-resource document. Every entry in **Requested scopes** must be in the registered set. Here `docs:write` isn't, so the developer switches to the station's own OAuth client and leaves the registration endpoint blank.